**Messages that have left the scope of your Safety Cases**

Expiry, removal of the flag, or absence from all of your Safety Cases can each leave a message unreadable through the Safety Cases API, on any platform. Don't assume one of these at the first failure, since the error can be temporary. Review the request against the limits on message reads, and after that try it again later. The symptom in question is a 404 error on only some message reads.